Yuki builds internal tools for an architecture practice. Her project connects Claude to a few tool servers of its own, and she wonders whether she has to add a setting that switches them all on in her automated job.

She does not. The Claude Code Base Action, which runs Claude Code in GitHub Actions workflows, always sets the Claude Code setting `enableAllProjectMcpServers` to `true`. It does so to ensure that MCP servers, which give Claude Code custom tools, work correctly. Yuki can leave that key out of the JSON in her `settings` input.

The action enforces no trust boundaries on its own, and Claude reads project-level configuration such as `.mcp.json` from the working directory. The caller is responsible for ensuring that the working directory and prompt are trusted. Workflows that process untrusted input, such as fork pull requests, should use `anthropics/claude-code-action` instead.